**Does trimming old turns hurt prompt caching? Diagnostics says `messages_changed`.**

*To keep requests small I drop the oldest messages and tidy up tool output before resending to the Claude API.*

Both habits can cause this. Cache diagnostics returns `messages_changed` when the model, system prompt and tools all match the previous request, but an earlier entry in `messages` was altered, reordered or removed instead of the list simply growing. Typical causes are truncated or edited history, and assistant turns or `tool_result` blocks that get re-serialized differently on resend.

Treat the history as append-only, and echo assistant `content` and tool results back verbatim. In Python, with `response` as the message the API just returned:

```python
messages.append({"role": "assistant", "content": response.content})
```